New hires at a mapping company keep asking the same question about the agent that processes terrain tiles: which pieces travel to Anthropic and which stay on the company's servers? A developer decides to write the answer into the onboarding notes.

For Claude Managed Agents (beta), the answer depends on the environment, the setting for where tools and code run. In a cloud environment, Anthropic receives the conversation history, tool results, the sandbox's files and state, skills, and memory stores. In a self-hosted sandbox, four of these still reach Anthropic: conversation history, tool results, skills, and memory stores. The sandbox's files and processes remain on the worker, the program you run to carry out tool calls. A tile file on the worker stays there, while text that a command returns about it is a tool result and goes to Anthropic.